**Q: I saved the subscription `id` from `events/subscribe`. I just pass that to `events/unsubscribe`, correct?**

No, the derived `id` is not accepted as input. In the MCP Events extension (SEP-3415, created 2026-10-05), `events/unsubscribe` finds a webhook subscription by the same key that `events/subscribe` uses: `(principal, delivery.url, name, arguments)`. You send `name`, `arguments` and `delivery.url`. The `principal` comes from the authorization layer, so you don't put it in the params.

```json
{
  "jsonrpc": "2.0",
  "method": "events/unsubscribe",
  "id": 3,
  "params": {
    "name": "incident.created",
    "arguments": { "severity": "P1" },
    "delivery": { "url": "https://proxy.example.com/hooks/client123" }
  }
}
```

The `"id": 3` here is the JSON-RPC request ID, not the subscription `id`. The result is an empty `Result`.